A product manager has approved an issue for an autonomous agent to build and wants to know what it is doing. The engineer beside her admits that the AWS logs for the agent's container are blank. Where else can they look?

The answer is the GitHub issue itself. In Anthropic's archived riv2025-long-horizon-coding-agent-demo, which builds full-stack applications from GitHub issues using AWS Bedrock AgentCore and the Claude Agent SDK, the container posts comments on the issue through direct API calls. LEARNINGS.md, the repository's deployment notes, names those comments as the most reliable observability channel until log delivery is fixed.

The notes offer this as a workaround for a specific problem: Python `logger.info()` output from the container may not appear in CloudWatch. While that remains unsolved in their deployment, she and the engineer can follow the run by reading the issue's comment thread.